**Can I use Terraform to give a service account access to one of my Anthropic workspaces?**

Yes. The Anthropic Terraform provider has a resource named `anthropic_workspace_service_account` that adds a service account to a workspace and assigns it a role there, so the membership is managed as code. You supply three values: the workspace ID, the service account ID and the role. The provider is in public beta, and Anthropic warns that breaking changes may require updates to your configuration. Install it only from the source address `anthropics/anthropic`, which is the only official one. A provider runs with access to your Anthropic credentials, so one installed from any other address could read them.